# Comparing the three summarization tiers in the knowledge-synthesis skill

Anthropic's knowledge-work-plugins GitHub repository contains an enterprise-search plugin, which searches a company's email, chat, documents and wikis with one query. Its knowledge-synthesis skill tells Claude how to turn the results into an answer. The shape of that answer depends on how many results the search returned, and the skill defines three tiers.

| Tier | Result count | Approach | Parts of the answer |
|---|---|---|---|
| Small | 1-5 results | No summarization; give the user everything | A direct answer synthesized from the results, each result's detail with context, full attribution |
| Medium | 5-15 results | Group by theme and summarize each group | An overall answer, a summary per theme, the top 3-5 most relevant sources, a count of items and where they were found |
| Large | 15+ results | High-level synthesis with the option to drill down | An overall answer based on the most relevant results, key findings with the number of supporting sources, top sources, the total count, an offer to dig deeper |

All three tiers open with an answer, but they report their evidence differently. A small set ends with full attribution. A medium set narrows the list to key sources and adds a count:

```
Key sources: [top 3-5 most relevant sources]
Full results: [count] items found across [sources]
```

A large set marks each key finding with "(supported by N sources)", names its top sources, and closes with these two lines:

```
Found [total count] results across [source list].
Want me to dig deeper into any specific aspect?
```